**Shell commands versus file tools for reads outside the session's folders**

Two ways of reading beyond a session's folders were treated differently in Claude Desktop v19.39161.1, released December 17, 2026. Claude's file tools kept refusing those reads. A shell command that could do the same thing, when run in Auto mode, stopped asking the person and was left to Auto mode's safety check. This held on third-party deployments in which Claude uses Anthropic's API directly, and the setting whose effect changed was `blockReadsOutsideWorkingDirectories`.